A PowerPoint file is available only from a slide deck in the Design and Slides beta of Claude Desktop for Claude for Government, while HTML (a web page) and PDF are offered for both decks and designs. To get any of these files, the user opens the item and, with a mouse or other pointing device, clicks **Export**. Anyone on a Claude Desktop version before 19.9903.0 has one extra step: clicking the title of the design or deck before **Export**.